**Retiring a home-made stream collector**

Lin runs the Java backend of a recipe app. She wrote her own class to gather Claude's streamed output into one message, another to tell streaming failures from other errors, and a small utility for reading response headers.

Anthropic Java SDK 0.9.0, released on 2025-03-25, added built-in counterparts. It introduced a message accumulator helper, an SSE exception type, and convenience methods for some response headers. SSE stands for server-sent events. The header methods covered some headers, not all of them.

Lin upgrades to 0.9.0, swaps her collector for the message accumulator, catches the SSE exception type, and keeps her utility for any header without a convenience method. She also checks her Jackson JSON library version, because 0.9.0 made the client throw on an incompatible one.